"It's on the drawing somewhere" leaves whoever picks up a nonconformance report next to repeat the work of finding the requirement, so a citation with no locator cannot be used. A complete citation names the document, gives the position inside it, identifies the characteristic, and records the stated value. Those four elements are what Anthropic's Claude for Manufacturing plugin requires of every requirement citation through its ncr-writeup skill.